**Can't find Tunnels API keys anywhere on my tunnel's page in claude.ai. Where do they get revoked, and who can do it?**

Look one level up, on the **Tunnels** page (**Organization settings > Tunnels**) in Claude Enterprise. An Owner, meaning an Owner or Primary Owner, uses **Manage keys** under **Tunnels API** to revoke active keys.

For a research preview MCP tunnel that says "Use connect tokens for this tunnel" or shows a **Beta token**, four possible exposures call for this: a Tunnels API key, a cluster, a host or an Owner's account. In any of them, the Owner revokes each active key, not only one that looks suspect. More steps follow the revocation, and they depend on which of the four could be exposed.